**Briefing: why ABC Legal chose Claude Managed Agents and how it is set up**

*Background.* Brandon Fuller is CTO of ABC Legal, a U.S.-based legal document delivery company. According to Anthropic's customer story dated August 17, 2026, he evaluated multiple frameworks before settling on Claude Managed Agents as the company's agentic harness.

*Requirements.* Fuller wanted versioning, observable sessions, workspace billing, model selection, memory primitives and MCP wiring. His most critical requirement was having no infrastructure to babysit.

*Division of responsibility.* Anthropic's managed infrastructure owns everything that makes an agent run: the execution loop, sessions, memory, the console and the models themselves. ABC Legal keeps the prompt, the tool list, the trigger logic, the audit trail and the feedback loop on outcomes.

*Capabilities that proved especially important at scale.*

- **Versioning.** Each push creates a new agent version with optimistic locking, and rollback is trivial.
- **Model flexibility.** Claude Sonnet is ABC Legal's default for most agents. Claude Haiku takes high-volume and fast tasks, and Claude Opus is used when deeper reasoning justifies the cost. Changing an agent's model is a one-line edit.
- **MCP wiring and credential vaults.** These connect agents to other systems: ABC Legal's own platform, with over 100 tools available; Metabase, for reporting; Slack, for human-in-the-loop interaction; and Atlassian, for project management.
- **Scheduled deployments.** Recurring agents run on cron schedules through Bitbucket Pipelines, which already handles repo access, secrets and billing.